**`nftables.service` on an Agent Proxy runner VM**

`nftables.service` needs attention on any Linux VM where a Claude Code self-hosted runner uses the egress rule for the self-hosted Agent Proxy (public beta). If the service is installed, active or not, starting or reloading it leaves running runners with no egress rule unless its config includes the rule file. Append this line to the end of the config, such as `/etc/nftables.conf`, and do so before you load the rule:

```text
include "/etc/claude-runner-egress.nft"
```